Download Plugin Version Archive, the Claude Enterprise Plugins API endpoint at `GET /v1/organizations/plugins/{plugin_id}/versions/{version}/content`, treats two kinds of plugin differently on the Compliance API activity feed. Fetching an organization-owned plugin leaves no record there. Fetching a plugin from a member's personal plugin marketplace can be recorded, though only while activity events are captured for the plugin's organization, and a record is not guaranteed.